**I've got a version ID from a Managed Agents memory store's history. How do I read what the memory said at that point?**

Fetch that version on its own. A memory version is the immutable snapshot written whenever a memory changes in a Claude Managed Agents memory store, a beta feature. Retrieving one gives you the same fields you saw in the version list response, with the full `content` body added. In Python, pass the version ID first and the store ID as `memory_store_id`:

```python
version = client.beta.memory_stores.memory_versions.retrieve(
    version_id,
    memory_store_id=store.id,
)
print(version.content)
```

A practical pattern is to list versions to find the one you care about, then retrieve it to read the text. The field is spelled `Content` in the C# and Go SDKs.